**There's an 88% figure in Anthropic's retail AI guide about executives spending more on AI. That's a PwC number, not Anthropic's own research, correct?**

Correct. Anthropic's "The enterprise AI transformation guide for retail" attributes the figure to PwC in its foreword. According to PwC as cited there, 88% of executives planned to increase AI investment in their teams that year, meaning the year the guide refers to as "this year." The same sentence gives a second PwC number: 53% of industries were increasing AI usage year-over-year. The 88% is a share of executives, while the 53% is a share of industries.